Changing whether the host must approve changes, or where approval is said to happen, takes a redeploy of the commerce-agents merchant agent (GitHub repository anthropics/commerce-agents). Both values are written into the agent's static prompt and into its refusals, which makes them per-deployment choices. The first is `require_host_approval`. The second should give the name of the approval surface that the deployment really uses, and that setting is `approval_surface`.